An idle event arrives just after a big batch ends in a pottery marketplace's product-description rewriter, and its stop reason is `retries_exhausted`. Should the job be filed as complete, since the batch did end?

It should not. In a Claude Managed Agents (beta) session with dynamic workflows, each ended workflow run is followed by an ending notice that the server sends the agent, and the agent takes a turn on it. A `session.status_idle` with `retries_exhausted` means the agent gave up on an error. That can happen before or after it read the notice, and the idle does not say which, so it never counts as done.

The client watches what the session does next. A return to `running` on its own means the agent is taking its turn on a notice, and the client waits for the next idle. With no such return, it treats the idle as a failed agent turn.